The `create` action on the `messages` resource of the Anthropic CLI (`ant`) issues a Messages API request built from flags:

```sh
ant messages create --model claude-opus-5-6 --max-tokens 1024 --message '{role: user, content: "Hello"}'
```

Here `--model` selects `claude-opus-5-6`, `--max-tokens` is set to 1024, and `--message` carries one user turn. The message value is written in relaxed YAML, so the keys `role` and `content` need no quotes. `--message` is repeatable, with each use appending one element to the array.